**Checking terminology match between Claude's summary and a lawyer's**

*Which score tells me if Claude uses the same phrasing our lawyers do?*

BLEU. It measures the precision of n-gram matches (n-grams are runs of consecutive words) between the summary Claude generated and your reference summaries. When the score is higher, the generated summary contains phrases and terminology similar to those in the reference. If your lawyers wrote the reference for a sublease agreement, a higher BLEU score points to Claude's summary sharing their wording. The metric was originally developed for machine translation, but it can be adapted for summarization tasks such as legal summarization. It is one candidate within a broader empirical evaluation, next to ROUGE, contextual embedding similarity, LLM-based grading and human evaluation.